**Chat** is one of two options, alongside **Cowork**, that the Claude message box can show. A conversation you start in **Chat** has no **Permission mode**, the setting that offers **Manual** and **Auto**. In such a conversation Claude follows the Google Drive connector's **Tool permissions**, which you find by selecting **Google Drive** at claude.ai/customize/connectors/yours.